**Removing privileges from a runner on a VM or in Docker**

Sessions run as the runner's user, so a Claude Code self-hosted runner behind the self-hosted Agent Proxy (public beta) can't run as root or be able to gain privileges. The example runner image does run as root until a user is added. That account has a home folder and a writable `--base-dir`, and no capabilities, `sudo` rights or extra groups. Docker containers are started with `--cap-drop ALL --security-opt no-new-privileges`. For a Linux VM, these commands create the `claude` user and its `/workspace` base folder:

```bash
sudo useradd --create-home --user-group --shell /usr/sbin/nologin claude
sudo install -d -o claude -g claude /workspace
```